Lucas, a freelance web developer, has the Claude desktop app open on its **Code** tab and wants Claude Code to work on a client project saved on his own computer. He cannot see where to tell it which directory to use.

The controls sit in the row under the prompt box. The first control there is the environment selector, which sets where the session runs; Lucas clicks it and picks the top entry in the **Local** group. Next to it is the project folder control. He clicks that, selects **Open folder…**, and chooses the client's directory. If a new session instead shows the environment above the prompt box, his app has the earlier layout. The Code tab requires a Pro, Max, Ultra, Team, or Enterprise subscription.